**Three texts, three jobs: `description`, `system` and the task brief**

A specialist in a Claude Managed Agents (beta) multiagent session is shaped by three pieces of writing. A concurrency reviewer, an agent that hunts for races, deadlocks, lost updates and retry bugs, shows how they differ.

The `description` is read by the lead agent, which chooses whom to spawn from each roster entry's name and description. It states what the agent does, what to hand it and what comes back. The reviewer's version asks for the changed file paths and the invariants that must hold, promises findings backed by file:line evidence, and adds that several reviewers can be spawned on one change for independent passes.

The `system` prompt is read by the specialist, and it fixes scope and report format. The reviewer is told to look only at the files it is pointed at. Each finding gives the file:line, the interleaving that triggers the bug and a suggested fix. A reviewer that finds nothing must say so plainly.

The task brief is written by the lead for each delegation. Each agent runs in its own thread, a context-isolated event stream, and threads have the container's filesystem in common but not their conversations. The brief must therefore spell out input and output paths.

Tool configuration backs up the word "read-only" in the description. In the Python SDK, the whole toolset starts disabled and three tools are turned back on:

```python
tools=[{"type": "agent_toolset_20260401",
        "default_config": {"enabled": False, "permission_policy": {"type": "auto"}},
        "configs": [{"name": n, "enabled": True} for n in ("read", "glob", "grep")]}]
```